Devon wrote a small watcher that pings a chat channel whenever a team's Claude Code configuration appears to change. It fired for the QA group this morning, but a comparison shows the group's settings are identical to yesterday's.

The watcher polls Get RBAC Group Claude Code Managed Settings (`GET /v1/organizations/claude_code/managed_settings/rbac_groups/{rbac_group_id}`) and compares `updated_at`. In the returned `BetaClaudeCodeRBACGroupManagedSettings` object, `updated_at` is the RFC 3339 time when either of two things last changed: the RBAC Group's settings, or its position in the order of groups. The position changes whenever the number of groups ahead of it changes, so the timestamp can move while the QA group's own settings stay the same.

To alert only on content edits, Devon can compare the `settings` field between polls. The Claude Code Managed Settings API is in beta and available to Claude Enterprise organizations only.